**Agents whose sessions should be independent**

Some agents are meant to begin each session with a clean slate, such as a chatbot whose conversations should have no connection to one another. State carried over from earlier sessions is unwanted in that design. Of the three context-management primitives in the Claude API (compaction, tool-result clearing and memory), the one to leave out is the memory tool, since its purpose is to write notes to persistent storage for later sessions. Check this starting recommendation against how your own agent actually behaves.